On November 5, 2026, individual Claude account holders got news of a beta release for asking questions about their own bank and card accounts. Anthropic's changelog post that day carried a Beta label, gave Individual as the account type, and said the feature was now available in beta. The feature it introduced is called Personal Finance in Claude.